**I saw Lovable listed in the Claude marketplace. What does adding it actually give me?**

The Lovable listing in the Claude marketplace is a connector called the Lovable MCP Server. Its short description reads "Build, iterate, inspect, and deploy Lovable apps," and the page offers an "Add to Claude" option. The server covers four kinds of work on Lovable projects: creating them, iterating on them, inspecting them, and deploying them. It does this through a set of named tools. Examples include `create_project` for creation, `deploy_project` for deployment, and `read_file` and `get_diff` among the inspection tools.